**How to migrate a Claude API cache warm-up from `max_tokens: 1` to `max_tokens: 0`**

Older applications often filled the Claude API prompt cache before real traffic arrived by sending a request with `max_tokens: 1` and throwing the reply away. A request with `max_tokens: 0`, called a pre-warm, replaces that workaround. The API runs prefill (it processes the prompt), writes the cache at the `cache_control` breakpoint and returns `content: []`. Three things improve: there is no one-token reply to discard, no output tokens are billed, and the purpose of the call is unambiguous. The normal cache-write charge still appears under `cache_creation_input_tokens`.

1. **Change the value.** Set `max_tokens` to `0` and delete the code that ignored the single-token answer.
2. **Turn streaming off.** If the warm-up was copied from a streaming chat request, remove `stream: true`. Together with `max_tokens: 0` it produces an `invalid_request_error`.
3. **Remove `output_config.format`.** A zero-token request that carries this field is rejected with the same error.
4. **Check `tool_choice`.** The values `{"type":"tool"}` and `{"type":"any"}` are both refused when `max_tokens` is `0`, so neither may stay in the warm-up.
5. **Compare thinking and effort with production.** These two settings are rendered into the prompt, and prompt caching is a prefix match on the rendered bytes. A warm-up whose thinking or effort differs from the real requests can write an entry that those requests never read. One setting cannot be copied: `thinking.type: "enabled"` (extended thinking) is rejected with `max_tokens: 0`.
6. **Confirm the breakpoint.** Place `cache_control` on the last block shared with real requests, such as the system prompt, and keep it off the placeholder user message.

A successful migrated call returns immediately with `stop_reason: "max_tokens"` and a populated `usage` block.